People in third-party deployments who looked for the System page or the Directory dialog after updating Claude Desktop on 2026-12-04 had to look elsewhere. Customize > Plugins > Discover became the place to browse plugins, and System carried the new name Desktop app. Both differences came with v18.35363.2, which regrouped and partly renamed the Settings pages to match the claude.ai layout.